A hobbyist named Tomasz connects his homemade chat tool to a remote server of research tools, and the very first call comes back as "401 Unauthorized." He assumes he has broken something and starts rereading his connection code.

Nothing is necessarily broken. In the example authorization discovery flow of the Model Context Protocol (MCP) specification, version 2026-07-28, this is the opening move: the MCP client sends a request carrying no token, and the MCP server answers HTTP 401 Unauthorized. Tomasz should treat that response as the start of discovery. The 401 may carry a `WWW-Authenticate` header, though it may also arrive without one, so his code has to cope with both cases. MCP clients must be able to parse `WWW-Authenticate` headers and respond appropriately to a 401 from the MCP server.